**Release history: User Profiles, webhooks and Claude Tag in the Anthropic Go SDK**

Three organization-level areas of the Anthropic Go SDK (`anthropic-sdk-go`) grew in overlapping steps between 2026-10-20 and 2026-11-17.

User Profiles reached general availability in 1.83.0 on 2026-10-20. On the same day, 1.84.0 added org webhook endpoints and events for user profile enforcement. The next day's 2.1.0 exposed enforcement on the profiles themselves, with a status, actions and a filter. On 2026-10-26, version 2.4.0 connected profiles to other resources by adding `user_profile_id` to External Keys and to Workspaces.

The set of webhook events then widened. Version 2.8.0 (2026-11-09) introduced `user_profile.program_status_updated` and had organization webhook endpoints accept it. Version 2.11.0 (2026-11-17) added events for external key failure and recovery, and one more profile-related identifier, the `user_profile_billing_not_authorized` error code.

Claude Tag followed its own track. Its endpoints appeared in 2.3.0 (2026-10-23) and were added for Claude Enterprise organizations. On 2026-11-10, version 2.9.0 extended the Slack channel settings with `reply_mode` and brought Claude Tag metrics into two analytics reports, summaries and users. Version 2.10.0 (2026-11-16) added Update Bundle for setting a Claude Tag Bundle's instructions and began returning those instructions on Bundle.

Only two of these releases, 1.83.0 and 1.84.0, belong to the 1.x line. Everything from enforcement status onward, including the Claude Tag features above, comes after 2.0.0 (2026-10-21), whose support for API version 2026-10-21 was a breaking change.